**Q: Why chain Claude Skills into a pipeline? What do I actually gain?**

The Claude Cookbook notebook "Claude Skills for financial applications", published October 15, 2025, names four key benefits of the pipeline approach, in which several document Skills run one after another in an automated workflow:

- The data is consistent across all documents.
- Total generation time is reduced.
- Token usage is optimized.
- The approach scales to multiple report types.

The example behind those claims is a Python workflow on the Anthropic SDK (2.0.0 or later) that creates an Excel analysis with the `xlsx` Skill, a PowerPoint summary with the `pptx` Skill and PDF documentation with the `pdf` Skill.